# Code review: a first computer toolset driver in TypeScript

The change under review subclasses `BetaAbstractComputerToolset20260801`, the beta class in Anthropic's TypeScript SDK that connects Claude's computer use tool to a desktop. `this.display` is the author's own desktop wrapper. These are the relevant lines as submitted:

```typescript
// inside class MyDesktop
screenshot = async (ctx: BetaToolsetCallContext, input: BetaComputerScreenshotInput) => {
  return { data: await this.display.pngBase64(), mediaType: "image/png" };
};

async type(ctx: BetaToolsetCallContext, input: BetaComputerTypeInput) {
  await this.display.type(input.text);
}

override async close(): Promise<void> {
  await this.display.close();
  await super.close();
}

// at the call site
const desktop = new MyDesktop(display);
```

**Arrow-function field.** The return value is right, but tools have to be methods. Rewrite this as `protected override async screenshot(ctx, input): Promise<BetaScreenshotResult>`, keeping the parameter types. Use the same shape for `cursor_position`, which returns `{ x, y }`.

**Wrong name for the typing tool.** TypeScript drivers spell it `type_`. Rename the method and mark it `protected override async`. When you add `key`, take a `BetaComputerKeyInput` and call `this.display.press(input.text, input.repeat ?? 1)` so the optional repeat count is honored.

**Shutdown order is reversed.** Closing the display first could cut it off while a call is using it. Put `await super.close()` on the first line and close the display after it.

**No `confirm`.** Once the class implements `type`, `key` or `hold_key`, the constructor raises a configuration error unless it gets a `confirm` callable or those tools are turned off in `configs`. A version that asks a person before each call, through your own `askUser()`:

```typescript
const desktop = new MyDesktop(display, {
  confirm: (ctx) => askUser(`Allow the "${ctx.member}" tool?`)
});
```

**Call site.** Pass the instance as `tools: [desktop]` to `client.beta.messages.toolRunner`, together with `model` (for example `"claude-opus-5-6"`), `max_tokens` and `messages`. Consume the runner with `for await` inside a `try`, and put `await desktop.close()` in `finally`.